# Design note: recording work items on Google Cloud (Anthropic managed)

**Context.** Our sessions run in a self-hosted environment through the beta Claude API on Google Cloud (Anthropic managed). Work arrives as `BetaSelfHostedWork` objects, which the environment worker polls for and executes in a self-hosted sandbox. We want a table with one row per work item.

**Row identity.** A work item is queued when a session is created, and also when a long-dormant session receives new messages. Since queued work is not limited to new sessions, rows are keyed on the work item's own `id`.

**Columns.** `created_at` is always a string, so its column is required. The columns for `acknowledged_at`, `started_at`, `latest_heartbeat_at`, `stop_requested_at` and `stopped_at` must accept null. All of these values are RFC 3339 timestamps. The `metadata` field, a map of user-provided string key-value pairs, is stored as received.

**Reference request.** The pre-built environment worker in the SDKs and CLI acknowledges items automatically, so we do not need to send this call. It is recorded here because its response has the object shape described above.

```bash
curl https://claude.googleapis.com/v1/projects/$ANTHROPIC_GOOGLE_CLOUD_PROJECT/locations/global/workspaces/$ANTHROPIC_GOOGLE_CLOUD_WORKSPACE_ID/invoke/v1/environments/$ENVIRONMENT_ID/work/$WORK_ID/ack \
    -X POST \
    -H 'Content-Length: 0' \
    -H 'anthropic-version: 2026-10-21' \
    -H 'anthropic-beta: managed-agents-2026-04-01' \
    -H "Authorization: Bearer $(gcloud auth application-default print-access-token)"
```

The URL names the project, the `global` location and the workspace, then continues after `invoke` with the usual Acknowledge Work path. The bearer token comes from `gcloud auth application-default print-access-token`.